**What kind of object comes back when I retrieve an external key?**

I'm fairly new to the Claude API's organization endpoints and am sketching out types for a client. When I call `GET /v1/organizations/external_keys/{external_key_id}`, what should I name the result, and what does it represent?

The return type is `BetaExternalKey`. It represents a CMEK external key config, and it belongs to the organization making the call. The "Beta" prefix matches the endpoint's place among the beta organization endpoints of the Claude API. One call to Get External Key gives you one such object: the config whose ID you placed in the path.